How a claim is denied, appealed or partly denied, how fraud indicators are scored by points, and when a claim must be escalated to the fraud-investigating SIU and then handled: these are topics of a made-up manual in Anthropic's Claude Cookbooks repository. The same invented text explains when to request an Examination Under Oath and how the SIU coordinates with law enforcement and the National Insurance Crime Bureau. All of it belongs to the sample manual of the fictional company Acme Insurance, stored at `cost_optimization/assets/policy_manual.md` in anthropics/claude-cookbooks, and none of it is real insurance policy.